**Empty thinking deltas from Claude Sonnet 5.6**

*I expected the reasoning summary to trickle in live. On Sonnet 5.6 I see silence, a few `thinking_delta` events with nothing inside, and then the text. Should I treat that as a hang?*

No, that timing is expected. When you stream from the Claude Messages API with `display: "summarized"`, the moment at which the summary appears depends on the model. On Claude Sonnet 5.6 and Claude Opus 5.6, it arrives once the reasoning has ended, so there is a pause ahead of it. Any `thinking_delta` events sent during that wait have an empty `thinking` string. Your client should tolerate those blank deltas and keep reading until the summary comes through.